When your token server and your plugin marketplace need different proxies, the script that fetches the token has to set the token server's proxy itself. The reason is that the script starts with a single set of proxy variables, chosen for the marketplace's host and used for all hosts the script contacts. In Claude Desktop on 3P, this script is the marketplace's `credentialHelper`, and the app passes it `HTTPS_PROXY` and `HTTP_PROXY` unless its own launch environment already defines proxy variables.